The Foundry resource chosen for the new deployment decides how much changes when Claude in Microsoft Foundry is migrated between Hosted on Azure and Hosted on Anthropic. Placing the new deployment in the same resource keeps the endpoint URL and authentication as they were. Placing it in a new resource means the application's endpoint and credentials must be updated to point there. In both cases the `model` parameter takes the new deployment name.